A data team lead distributes a company skill for Claude Code and assumes that analysts' personal plugins can no longer interfere with it. Is the skill fully protected?

Only partly. At `session.append`, the sec-default mod holds a skill's body as a call of the Skill tool hands it over, and that hold does one thing: it stops the row from being reworded in transit into the conversation. A person's `tool.call` hook can still answer for a Skill call itself, or swap `input.skill`, just as it can for any tool. An analyst's plugin could therefore change which skill gets called even though it cannot edit the delivered row. The setting that closes this gap is `allowManagedModsOnly`, so that is what the team lead needs if those hooks must be shut out.